The MCP connector in Claude's Messages API (beta) is configured through two components. The first, the MCP server definition, sits in the `mcp_servers` array and gives the connection details of a Model Context Protocol server: its URL and authentication. The second, the MCP toolset, sits in the `tools` array and sets which tools are enabled and how they are configured. A Python request contains both arguments:

```python
mcp_servers=[
    {
        "type": "url",
        "url": "https://example-server.modelcontextprotocol.io/sse",
        "name": "example-mcp",
        "authorization_token": "YOUR_TOKEN",
    }
],
tools=[{"type": "mcp_toolset", "mcp_server_name": "example-mcp"}],
```